Transcription & Subtitles is a plugin listed in the Claude marketplace on claude.com. It works on an audio or video file from the user's MegaScenes library and turns the speech in that file into text and into SRT subtitles. The SRT subtitles come with timestamps, which tie the lines of text to points in the recording.